**Q: I assumed I'd kick off my Zoom auth work by running `zoom-oauth` myself, since it has OAuth in the name. That's the starting point in the Zoom plugin, right?**

No. In the Zoom plugin for Claude (anthropics/knowledge-work-plugins), the `zoom-oauth` skill carries this line in its front matter:

```yaml
user-invocable: false
```

It is background reference for Zoom auth and token lifecycle behavior. The skill's own instruction is to prefer `setup-zoom-oauth` first. The plugin's README lists `/setup-zoom-oauth` among its slash workflows, where it chooses the auth model, scopes and redirect flow for a Zoom app. After that step, `zoom-oauth` supplies the exact flow, scope and error details.